An infrastructure lead wants the shell commands that Claude runs to reach only the company's Git host and build server. The field for this is **Allowed egress hosts**, on the **Capabilities** page under **Organization settings > Desktop 3P** in the Enterprise Admin Console. With hosts listed there, Claude Code in the terminal runs Bash commands in its sandbox on macOS, Linux, and WSL2. Those commands can reach the listed hosts, the organization's OpenTelemetry endpoint, and `api.anthropic.com` unless **Block nonessential telemetry** is on. The limit has gaps that she should plan around. A developer can exclude a command from the sandbox in their own settings. On native Windows, or wherever the sandbox can't start, the list doesn't limit Bash commands. A list that has a `*` entry has no effect in the terminal.